Changing how the Model Context Protocol (MCP) project is governed takes two steps by two groups. The proposal has to come from a Lead Maintainer, since no other role is permitted to put forward an amendment to the governance structure. Approval then rests with the Core Maintainers, and two-thirds (2/3) of all of them must agree before the change takes effect. This division is stated in the Amendment procedure of SEP-2085, a proposal dated 2025-12-05 whose Final text records the design as accepted.